**Q: Is `ANTHROPIC_IDENTITY_TOKEN` where my API key goes when provisioning a Claude Platform MCP tunnel?**

No, that variable holds an OIDC JWT issued by the host's own identity provider. The setup component for MCP tunnels (research preview on Claude Platform) uses it to authenticate through Workload Identity Federation, together with two identifiers:

```bash
export ANTHROPIC_FEDERATION_RULE_ID=fdrl_...
export ANTHROPIC_ORGANIZATION_ID=00000000-0000-0000-0000-000000000000
```

Substitute your real rule ID and organization ID, then set `ANTHROPIC_IDENTITY_TOKEN` to the JWT. The Workload Identity Federation guide for your provider explains how to register the issuer, set the rule's subject and mint the token. Watch the audience while you do so: the value configured on the federation rule must be the same audience that you request when minting.